Going back to self-hosted Claude Managed Agents 0.17.0 or an older release involves more than the server's files, because something that your clients send can be refused by those releases. The item to look for is the `self-hosted-2026-12-01` beta. Take it out of the clients as part of the rollback, and do so while they're stopped.